Argo CD and `kubectl apply` installs each need a cleanup action before the stored credentials of a compromised Claude Enterprise MCP tunnel are deleted from a Kubernetes cluster. With Argo CD, delete the Application if you won't reuse it, because automated sync brings the Deployment back. With `kubectl apply`, delete the resources in this install's manifests from the cluster. Credential deletion follows once this is done.